A supplier prices 100 a year very differently from 10,000 a year, and it cannot price against a missing row. For those reasons an RFQ (request for quote) needs historical usage, open demand and a clearly marked forecast, each with its window and as-of date or an explicit absence. A usage row might read "1,200 lb over 2026-07-20 to 2026-08-28, as of the 2026-08-31 export." Saying only that no usage exists is not enough. Anthropic's Claude for Manufacturing plugin calls these three figures the demand picture, which its `supplier-quote-request` skill builds in Step 3.